**My app already has `clips:write` for uploading to Zoom Clips. I'm assuming it can also hand a clip over to a different owner?**

No, Transfer clips owner is listed only under `clips:write:admin`. In the Zoom plugin's `classic-scopes.md` list of Zoom's classic OAuth scopes, `clips:write` has six associated APIs:

- Upload clip file
- Upload clip multipart files
- Initiate and complete the multipart file upload for a clip
- Delete a clip(soft delete)
- Delete a comment
- Remove the collaborator from a clip

The admin scope, `clips:write:admin`, covers the same six and adds Transfer clips owner. Under both scopes, deleting a clip is a soft delete.